**Q: I'm writing client-side validation for a form that creates Claude Managed Agents agents on Amazon Bedrock. What are the size limits on the text fields?**

The beta Create Agent endpoint for Amazon Bedrock, `POST /anthropic/v1/agents`, sets these limits:

- `name`, the agent's human-readable name, is required and runs from 1 to 256 characters.
- `description`, which says what the agent does, is optional and holds up to 2048 characters.
- `system`, the agent's system prompt, is optional and holds up to 100,000 characters.
- `metadata`, a set of arbitrary key-value pairs, is optional and holds at most 16 pairs, with keys up to 64 characters and values up to 512 characters.

Both `description` and `system` also accept null. An empty `name` falls below the one-character minimum.